`04-protocol-operations.md` defines Step 4 of the clinical-trial-protocol skill in Anthropic's anthropics/life-sciences repository. Running this subskill creates two new files: `waypoints/04_protocol_operations.md`, which holds Sections 8-11 of the protocol, and `waypoints/02_sample_size_calculation.json`, which holds the sample size results. It also updates two existing files, `waypoints/02_protocol_metadata.json` and `waypoints/intervention_metadata.json`, so that each marks step 4 as complete.